Owners often want one part of a growth report rather than all five views. A budget question such as "Where should I spend next month" calls for channel trend and campaign return, with the three actions leaning toward budget. Asking "What's selling" needs only product performance, while "Are we getting reviews" needs only sentiment. Funnel conversion and stalled deals answer "How's the pipeline," and campaign return with a sentiment check answers "How did the campaign do." Anthropic's Small Business plugin lists these slices as scope variants in its growth-pulse skill.